To describe a person by identifier, name, gender and date of birth in FHIR R4, the `fhir-developer` skill in Anthropic's Claude for Healthcare plugin shows JSON in which `identifier` is an array of `system`/`value` pairs and `name` holds a `family` string and a `given` array:

```json
"identifier": [{"system": "http://hospital.example.org/mrn", "value": "12345"}],
"name": [{"family": "Smith", "given": ["John"]}],
"gender": "male",
"birthDate": "1990-05-15"
```

The same sample adds an `id` and a `meta` object carrying `versionId` and `lastUpdated`. These elements belong to the Patient resource, and the skill's resource examples reference states that none of them is mandatory, because Patient has no required fields.